Quarterly comparisons are the plan for a Claude-based assistant that answers questions about 3D-printer settings: run the same questions in spring, change the model or prompt, then run them again in summer. The developer assumes that real logged questions always beat invented ones.

Logs are the most faithful source of inputs for an eval, which is a set of examples plus a runner and a grading method for a Claude app. That advantage holds only if the data can be kept. An eval built on production data that must later be deleted cannot be re-run next quarter, and that makes it worse than a synthetic eval that the team can keep and run again. So the developer checks first whether a retention policy applies to the logs. If the answer is that they will be deleted, durable synthetic cases serve the spring-to-summer comparison better.